**Prosper Global: gains from Claude beyond the CARM team**

Prosper Global is a global humanitarian organization that runs more than 200 programs across 30+ countries. It piloted Claude in its Community Accountability Reporting Mechanism (CARM), the channel through which the people it serves can ask questions, make suggestions or report problems. The Claude customer story on Prosper Global states that the gains extended well beyond that one team. Emily Joy, a director on the organization's corporate partnerships team, pointed to "the work that Claude has enabled that just wouldn't have been possible before."